**When flagged messages get no violation category**

A review of flagged messages may find them within acceptable use, or the records reviewed may not support any judgment about a category. The Claude platform's beta Compliance API has a label for each outcome. Acceptable use after review is marked `benign`, and records that cannot support a category judgment are marked `undetermined`. Both belong to `BetaComplianceReviewPolicyCategory`, the type in which Anthropic states its reason for a flag.